A plugin author who wants a skill's description quality, content organization and progressive disclosure (keeping SKILL.md lean and moving detail to references/) checked can ask, "Review my skill and check if it follows best practices". According to the skill-development skill in Anthropic's plugin-dev plugin for Claude Code, this is the way to use the skill-reviewer agent, which it recommends as part of validating a skill.